**How do I check what Claude has saved about our Slack channel? I think it picked up something wrong, and I'm not an admin.**

Ask it in the channel:

```
@Claude what do you remember about this channel?
```

Claude Tag keeps notes for each Slack channel and reads them while working there, and that question shows you what its memory holds. You don't need admin rights to fix a mistake: anyone in the channel can correct or remove entries. The memory accumulates for the team as a whole, so a correction you make changes the notes Claude reads when any teammate asks for help in that channel.